At an education app, counsel sees two tickets in the same week: one says "reading game for children" and the other says "study planner for teen users". A junior colleague asks why the morning digest would treat them differently when both concern young people.

The launch-watcher agent in Anthropic's claude-for-legal product-legal plugin keeps two age-related privacy triggers apart. A ticket that mentions "under 13", "children" or "COPPA" triggers a children's privacy review. A ticket that mentions "teen", "minor", "13-17", "age-appropriate" or "student" triggers a teen / age-appropriate-design review. The agent file explains the split in four words: "different regime, different calibration". So the reading game ticket is flagged for the first kind of review and the study planner ticket for the second.